**Q: Claude Doc to Canva from Claude Desktop: possible?**

Yes, through the Share menu. Claude Desktop v4.4212.0, released on 2026-10-29, added Send to options for partner apps there, and Canva is one example of such a partner app. The options were added for the case where a Claude Doc is open on its own page, so open the document that way first. Then open the Share menu and choose the Send to option for the partner app you want. If you don't see the options, check that your Claude Desktop version is v4.4212.0 or later and that the Claude Doc is on its own page.